**Q: My MCP server is pure Python, so I assume Node.js is irrelevant to testing it with `mcp dev`. Right?**

That assumption will trip you up. The `mcp dev` command now starts version 2 of the MCP Inspector, the browser-based tool for testing MCP servers, and version 2 requires Node.js 22.19 or later. The requirement comes from the inspector, so it applies even though your server code is Python. Before running `mcp dev mcp_server.py`, make sure two things are in place: your project's Python environment is activated, and the Node.js on your machine is at 22.19 or newer.